**Troubleshooting: lessons and workbooks built with Claude Opus 5.5**

These entries cover sessions in which Claude Opus 5.5 diagnoses a misconception and then builds an interactive lesson, a workbook from your data and a concept map.

*A number in the signal audit differs from my own count.*
The signal audit is the workbook tab that shows which screening criteria predict success. If you recounted one of its figures from the raw rows of your export and reached a different result, identify that number to Claude. It will redo the calculation and lay out its working. Had the two numbers agreed, that match would have been grounds to depend on the other figures in the same tab.

*I keep ending messages with "and remember to..." in case my requirements get lost.*
Those reminders can go. Say what you want once, at the start. Opus 5.5 adheres precisely to instructions during the diagnostic questions, while it constructs the three artifacts, and across follow-up requests. A request such as "check my reasoning as we go", made in the first message, does not need to be made again.

*I don't know what to write in my first message.*
Two things are enough to begin: the concept that has you stuck and the parts you already grasp. Claude uses them as the starting point for its explanation. "I understand basic probability but I can't follow base rate arguments" gives it a sharper start than "I don't understand statistics." The diagnostic needs no files; attach a CSV or XLSX export only if you want the workbook built on your own figures.